**A memory store that allows reads and deletes but no new writes**

Suppose a Claude API memory store, a beta container for agent memories, still lets you read memories, delete them, redact their versions and delete the whole store. At the same time, it can't be added to a new session, it can't be updated, and no memory in it can be created or changed. That combination is the state of an archived store, shown by a timestamp in its `archived_at` field, and it is irreversible.